**What the Claude Tag Google connection adds**

Connecting Google Drive, Calendar, and Gmail to Claude Tag lets Claude ground its answers in the team's documents. In any channel where the connector is on, Claude can read documents, spreadsheets, calendar events, and email, using its own credential rather than a person's. The connector is shared, so with Google sign-in, anyone in such a channel can ask Claude to read whatever the connected account can see. For that reason, admins should sign in with a dedicated Google account instead of their own.